# Design note: API key scope and revocation across Claude Console Workspaces

A Claude Console organization separates API resources by use case into Workspaces, and the scope of an API key determines where that key works.

## Scope

Workspace keys are legacy. Such a key works only in the Workspace where it was created. Personal keys and service account keys are scoped in one of two ways, either to a single Workspace or to the organization. An organization-scoped key works in several Workspaces, so it suits a job that spans them, while a key scoped to one Workspace suits a project that lives in just that Workspace.

## Creation

Keys are handled on the API keys page at platform.claude.com/settings/keys. Selecting a Workspace in the dropdown menu narrows the list to that Workspace's keys. Click "Create key," give the key a descriptive name, and click "Create key" again.

## Revocation

The ellipsis next to a key offers two ways to revoke it, "Disable API key" and "Delete API key," each followed by a confirmation. Deleting is permanent and cannot be undone.

Keys are also affected when a whole Workspace is archived. Archiving is meant for a Workspace that is no longer needed but whose historical data should be kept, and it is started from the ellipsis next to the Workspace on the Workspaces page. It archives all API keys in that Workspace, and it cannot be reversed. Listing the Workspace's keys beforehand shows which ones the action will cover.